**Does a long quoted paragraph inflate the output count?**

A developer sends a manual chapter as one large text block in a `search_result` and enables citations. Each reference in the Claude Messages API response repeats that whole block, and the developer wonders whether the repetition raises output tokens. It does not. The repeated passage lives in the citation's `cited_text` field, which is left out of the output token count.